Eight differentiation rules, labelled R1–R8, are stored in per-subject reference files together with document content templates, the differentiation.json mapping, curriculum detection and guidance on identifying the lesson being adapted. Steps 1 and 3 depend on this material, so Claude must first detect the subject and load `references/math.md`, `references/ela.md`, `references/science.md` or `references/social_studies.md` accordingly. This mandatory load happens in Step 0 of `k12-lesson-differentiation`, a skill in Anthropic's anthropics/k12-teacher-skills repository.